**Extended thinking: budgets and model support**

Extended thinking is a feature of Claude Platform that operates under budget rules. Its availability is also stated per model, which means that support on one Claude model says nothing certain about another. Before building on extended thinking through the Claude API, a developer has two things to establish: whether the intended model supports the feature, and whether the request follows the budget rules that govern it.